A warehouse shift lead has Claude draft a handover note that should call out one coworker and point everyone to the room where deliveries are discussed. The draft contains codes in angle brackets, and he asks what they are. They are mentions written in mrkdwn, the markup syntax Slack uses. The slack-messaging skill, part of the partner-built Slack plugin in the anthropics/knowledge-work-plugins repository, shows two forms:

```
<@U123456>
<#C123456>
```

The first is a user mention, made of `@` and the user ID inside angle brackets. The second is a channel mention, made of `#` and the channel ID inside angle brackets. `U123456` and `C123456` are only examples, so his note needs the actual ID of the coworker and the actual ID of the deliveries channel in those positions.